Spring Security and WorkOS each have their own way to expect ES256 on ID tokens from Sign in with Claude (beta). Spring Security is configured with a resolver that returns ES256 as the expected algorithm, described under Advanced Configuration for OAuth 2.0 login at https://docs.spring.io/spring-security/reference/servlet/oauth2/login/advanced.html. WorkOS has a setting named **ID token signing algorithm** in the OIDC connection's **Advanced settings**, which is set to ES256 there.